**Before and after: editing a custom tool definition for Claude Managed Agents**

This first draft of a custom tool, a tool that your own application executes, says little and sets no policy:

```json
{
  "type": "custom",
  "name": "tickets",
  "description": "Ticket helper.",
  "input_schema": {
    "type": "object",
    "properties": { "ticket_id": { "type": "string" } },
    "required": ["ticket_id"]
  }
}
```

With `permission_policy` absent, the tool gets the default, `always_allow`. The field belongs to each tool, sits beside `input_schema`, and also accepts `always_ask` and `auto`. The revision:

```json
{
  "type": "custom",
  "name": "reopen_ticket",
  "description": "Changes a closed support ticket's status back to open.",
  "input_schema": {
    "type": "object",
    "properties": { "ticket_id": { "type": "string" } },
    "required": ["ticket_id"]
  },
  "permission_policy": { "type": "auto" }
}
```

**The policy became `auto`.** That is the recommendation for a new custom tool whose client reads `evaluated_permission` on each `agent.custom_tool_use` event before running anything.

**The name and description became specific.** `auto` depends on both, so the description now states what the tool changes.

**`always_ask` was considered and not needed.** It is the recommended choice when a person must approve the call, when the effects can't be undone, or when relayed end-user text alone should not make the tool run. A ticket can be closed again, and nobody has to sign off on reopening it. A tool that erased tickets permanently would call for `always_ask`.

Later edits carry a trap. An update replaces `tools`, so sending `reopen_ticket` without `permission_policy` resets it to `always_allow` with no warning. Include the policy each time. When deciding whether an update is due, compare only the fields you set, since a read can return fields and defaults you never sent.